A coding bootcamp's platform shows students an agent refactoring a sample project. The instructors want students to read the hints that the agent receives from a second model, word for word, as a lesson in how to plan a refactor.

In Claude Managed Agents (beta), the second model is an advisor, consulted mid-turn by the session's primary thread. Displaying its words requires a plaintext advisor, one whose advice reaches the client as readable text, such as `claude-opus-4-8`. That choice is valid only when the agent's own model is `claude-opus-4-8` or below. In the Python SDK:

```python
agent = client.beta.agents.create(
    name="Refactoring demo",
    model="claude-opus-4-8",
    system="You refactor the sample project step by step.",
    multiagent={
        "type": "multiagent_20261001",
        "advisor": {"type": "enabled", "model": "claude-opus-4-8"},
        "subagents": {"type": "disabled"},
        "workflows": {"type": "disabled"},
    },
)
```

Equal models can pair. The pairing is checked when the agent is saved, and an invalid one returns a 400.